On Google Cloud Storage you follow the `message` and repeat the attach request, while on Amazon S3 a repeat achieves nothing and the `message` explains why. That split applies to one failure when attaching a customer-owned bucket as External Storage through the Admin API, in the Enterprise Frontier Safeguards beta. You're looking at it when `error.details.error_code` is `storage_verification_failed` and `error.details.failed_checks` contains just one object, with `check` set to `transcripts_support`.